Anthropic cannot verify that a developer's tools will work as intended or stay unchanged, and it has no control over which tools developers choose to make available. For that reason, users are told to use plugins only from developers they trust. This caution appears on the Claude marketplace page for Trussi AI, the plugin that links the Trussi roofing CRM to Claude.